**Glossary: terms around Linked billing's older scope**

Linked billing is a Claude Platform OAuth feature, in beta on the Claude API. It lets your customers pay for the Claude usage in your product through their own Claude organizations. The entries below matter most for long-established apps.

**`org:billing_attribution`.** A deprecated OAuth scope. You may find it on an app that was created before `billing:attribution` existed. It comes with two rules. A request must name it with no companions: adding `billing:attribution` or `offline_access` produces `invalid_scope`. Removal is also permanent, so an app that drops it on the **Permissions** tab in the Claude Console can't regain it.

**Pushed authorization request.** The request to `auth.claude.com` that states which scopes your app asks a customer to approve.

**Code exchange.** The call that follows a customer's approval. For someone who approved `org:billing_attribution` and nothing else, the response includes an `access_token` field. That value isn't the customer's own access token and must not be used as one, because this kind of approval gives the customer no token.

**Operator service account.** The identity that your back end authenticates as. For a customer whose sole approval is the deprecated scope, no other identity can bill their usage.

**Operator-only authentication.** The setting that lets the operator service account bill linked customers. With it turned off, only customers' own access tokens can bill, and customers on the deprecated scope have none, so billing them stops.

**Connection.** The link between one customer and the app that they approved. Its end is the other event that stops billing for a customer on the deprecated scope.